An HTTP `529` overloaded response that ends a Claude Code turn reaches hooks labeled `server_error`. That label is one of the error types that the `StopFailure` event, which runs when a turn ends on an API error, reports in its `error` field. The remaining types are `authentication_failed`, `oauth_org_not_allowed`, `cloud_credential_error`, `account_on_hold`, `billing_error`, `rate_limit`, `invalid_request`, `model_not_found`, `max_output_tokens`, and `unknown`. Because the matcher filters on this field, a hook meant to catch overloaded responses matches `server_error`.